**Temporary admin for a migration: what access is left afterward?**

*Plan: promote a developer to organization admin on Claude Platform for two weeks, then drop her back to developer. Do I have to add her to workspaces during that time, and clean up after?*

Neither is needed for the access that comes with the role. On promotion to organization admin (or to billing), a member gains automatic access to all workspaces. On demotion from admin or billing to user or developer, the member loses access to all workspaces except those where a role was manually assigned.

So after two weeks she keeps only the workspaces in which someone manually gave her a role. Everything she reached purely through the admin role goes away when you demote her.